Tomasz runs the website for a language school. After he moved the booking page to a new address, teachers trying to connect their Zoom accounts hit an error at the point where Zoom should send them back to his site.

The Zoom plugin, a partner-built Claude plugin in the anthropics/knowledge-work-plugins repository, covers this in its OAuth error reference as error 4709, "Redirect URI mismatch." The `redirect_uri` is the address to which the user returns after authorizing the app. Error 4709 means that `redirect_uri` is missing, that its value is null, or that it is incorrect.

The recommended fix is to verify that `redirect_uri` is entered correctly and that it matches the app configuration. For Tomasz, that means comparing the address his site sends with the one set in his Zoom app's configuration.